**404 on a continue call in a Claude message thread. Steps, in order?**

For message threads (beta, Claude Messages API):

1. Read `error.details.error_code`. Proceed only if it is `thread_not_found`. A 404 for an unknown model is not a thread error and needs a different fix.
2. Take the full conversation from your own copy.
3. Send it as a new create request, including `system` and `tools` and the `message-threads-2026-08-12` beta header:

```json
"thread": {"type": "create"}
```

4. Use that response's `id` as `previous_message_id` on the next continue request.

Should the continue request right after this replay hit `thread_not_found` too, send the conversation without `thread`.